`prior-auth-review-skill`, the payer-side prior authorization (PA) skill in Anthropic's anthropics/healthcare repository, is invoked with one line:

```
Use the prior-auth-review-skill
```

The description in its SKILL.md also lists requests for which the skill should be used: "Review this PA request", "Process prior authorization for [procedure]", "Assess medical necessity" and "Generate PA decision".